**One citation unit per speaker turn**

*I'm analyzing podcast interviews with Claude, and ideally the smallest thing it cites is a whole speaker turn. I've been exporting to plain text. Would PDF help?*

PDF wouldn't change it, because the Claude API's citations feature automatically chunks both plain text and PDF documents into sentences. For transcripts, bullet points and similar content where you want more control over granularity, send a custom content document. In that format you provide the content blocks, and the API uses them unchanged with no further chunking. Make each speaker turn its own block, and the turn becomes the minimum citable unit. Citations then identify a 0-indexed range of blocks in the list you supplied. Remember to enable citations on that document and on every other document in the request.